**Packaging checklist before publishing a plugin**

A build job that packages a plugin for a Claude Enterprise organization can confirm these points first:

1. The output is a ZIP file whose name ends in `.zip` or `.plugin`.
2. Entries use DEFLATE or STORE compression, with no encryption and no symbolic links.
3. No file inside ends in `.zip`. An `.mcpb` or `.dxt` packaged MCP server may stay.

A single folder around all the contents is fine. These are the Plugins API's archive rules for creating a plugin or a version, and sending individual files instead of one archive is the alternative.